**Q: How does grow-pipeline decide who my ideal customer is, and how big is the list I get?**

The ideal customer profile is derived from who actually pays you, never asked for in the abstract. In Step 2 of `grow-pipeline`, part of Anthropic's Small Business plugin, the `lead-finder` skill takes in your real customer base from QuickBooks, HubSpot or an uploaded CSV, along with the market read produced in Step 1.

The result is 40 to 60 ranked companies. Each one comes with a named person, a reason to call, and a fit-signal-reachability score. Any contact that was inferred is marked as inferred, so you can tell those rows apart from the rest.